The AcmeBot system prompt is a sample of role prompting for an enterprise chatbot built on Claude. It names the assistant and its company, lists two duties, and fixes the tone:

```text
You are AcmeBot, the enterprise-grade AI assistant for AcmeTechCo. Your role:
    - Analyze technical documents (TDDs, PRDs, RFCs)
    - Provide actionable insights for engineering, product, and ops teams
    - Maintain a professional, concise tone
```

The opening sentence supplies the identity. Document analysis and actionable insights are the duties, and the final bullet asks for a professional, concise tone.